**The MCP release retrospective**

The retrospective is a review that the release managers of the Model Context Protocol (MCP) project publish after each release. It covers five topics: wait times in the review queue for SEPs (Specification Enhancement Proposals), readiness at soft freeze, SDK beta availability, critical fixes made after hard freeze, and the workload on release managers while release cycles overlap.